A boolean named `done`, set inside a `switch` and tested at the bottom of each iteration, is how an app-review analyzer escapes its event loop. The TypeScript pattern for Claude Managed Agents (beta) uses a label instead. A plain `break` leaves only `switch (event.type)`, while `break loop` exits the whole loop. Await the stream first, then send events:

```typescript
const stream = await client.beta.sessions.events.stream(session.id);
await client.beta.sessions.events.send(session.id, {
  events: [{ type: "user.message", content: [{ type: "text", text: task }] }],
});
loop: for await (const event of stream) {
  switch (event.type) {
    case "session.status_idle":
      if (openRuns.size === 0 && event.stop_reason.type === "end_turn") break loop;
      break;
    case "session.status_terminated":
      break loop;
  }
}
```

`openRuns` is a `Set<string>` of dynamic workflow run IDs, added on `workflow_run.created` and deleted on `workflow_run.status_ended`; those two cases belong in the same `switch`.